A data analyst at a sales team pulls details for past Zoom calls by their long unique identifiers. Most lookups work, but a handful fail, and he notices that the failing identifiers have slashes in odd places.

Zoom meetings have both a Meeting ID and a UUID, and the analyst is using UUIDs. The `build-zoom-rest-api-app` skill from the partner-built Zoom plugin in anthropics/knowledge-work-plugins says double-encoding is required for certain UUIDs in the Zoom REST API. Two patterns trigger the rule:

- the UUID starts with `/`
- the UUID contains `//`

The fix is to test each UUID for those patterns before building the request and, when either one matches, run the encoding step twice instead of once. The skill counts this among the things to know before making any API call, and it documents Meeting ID versus UUID handling in `concepts/api-architecture.md`.